**Q: My Claude Agent SDK script should let the agent edit files without asking for approval each time. Which setting handles that, in Python and in TypeScript?**

A: Set the permission mode to `acceptEdits`, which auto-accepts the agent's file edits without prompting. The option is `permission_mode` in Python and `permissionMode` in TypeScript.

```python
from claude_agent_sdk import ClaudeAgentOptions

options = ClaudeAgentOptions(permission_mode="acceptEdits")
```

```typescript
const opts = { permissionMode: "acceptEdits" as const };
```

To be able to undo those automatically accepted edits, combine it with file checkpointing, the SDK feature that backs up files before the Write, Edit or NotebookEdit tools modify them. Add `enable_file_checkpointing=True` and `extra_args={"replay-user-messages": None}` in Python, or `enableFileCheckpointing: true` and `extraArgs: { "replay-user-messages": null }` in TypeScript.